`BudgetTokens`, the fixed thinking budget on `ThinkingConfigEnabled` in the Anthropic C# SDK, has a different status depending on the Claude model. It is removed on Fable and Mythos 5/5.1/5.2, Opus 4.7+ and Sonnet 5+, where a request that sends it gets a 400. It is deprecated on Opus 4.6 and Sonnet 4.6. All of these models use adaptive thinking instead, in which the model decides when and how much to think.

```csharp
// Removed or deprecated on these models:
new ThinkingConfigEnabled { BudgetTokens = N }

// Use instead:
new ThinkingConfigAdaptive { Display = Display.Summarized }
```